**Keeping cost comparisons clean when tuning a Claude app**

Old prompt text and outdated API parameters distort any later comparison between Claude configurations. A developer using an eval to lower the cost of a Claude-powered app therefore cleans up two things before recording numbers that matter: the prompt itself, and the request parameters, which are checked against what the Claude API currently accepts. This one-time, inexpensive step de-noises all subsequent measurements. It is known as the prompt and request-config audit.